The overhead figures for `computer_toolset_20260801` and `browser_toolset_20260801` do not absorb the cost of other tools in a Claude request. Bash and text editor tools used with computer use bring their own token costs. With browser use, the same is true of the computer use tool, the bash tool, the text editor tool and any tools you define yourself. On Claude Sonnet 5, for instance, `text_editor_20250728` adds 974 input tokens to the computer toolset's roughly 4,590.